**Why a Rust MCP server reports `rmcp`'s name and version**

If a Rust Model Context Protocol (MCP) server identifies itself with the `rmcp` crate's name and version, its `get_info` method is returning a `ServerConfig` that never received the server's own identity. The fix, shown in the 2026-07-28 weather server tutorial, is a single assignment of an `Implementation`, built from a name and a version string, to the `server_info` field before the config is returned:

```rust
fn get_info(&self) -> ServerConfig {
    let mut info = ServerConfig::default();
    info.server_info = Implementation::new("weather", "1.0.0");
    info.capabilities = ServerCapabilities::builder().enable_tools().build();
    info
}
```